Two sets of path rules should end up on your proxy or firewall after an upgrade of self-hosted Claude Managed Agents from 0.16.0 or earlier, if it had path rules for the server before. One set serves the console on your server and any old sandboxes, which still use `/cma-onprem/`. The other serves the upgraded release, whose requests can fail without it. That second set repeats each existing rule under the prefix `/cma-server/`.